An indie game designer has built a long-running text adventure on the Claude API. He asked the API to summarize the first several chapters of a player's story and received the summary back. Now he is unsure what to do with it. Should it go at the end of the next request? Should the old chapters be sent along too?

What he holds is a signed compaction block, the summary returned by on-demand compaction when an application sends the top-level `compaction` parameter. On later requests, the application sends that block first, in place of the messages it summarizes. So the designer drops the early chapters from the request and puts the block at the front, where they used to be. On-demand compaction was announced on September 14, 2026, in beta on select models on the Claude API, with the `compact-2026-09-04` header.